**I've done a few big ports, and sampling is usually where verification goes wrong. How does the Claude Code Migration Kit choose the files that its dependency-map reviewers look at?**

In `prompts/01-dependency-map.md`, each of the two skeptic reviewers who verify the map takes 20 files. Half of each sample is random, and the two reviewers draw those files from non-overlapping halves of the file list. The other half is adversarial, with the categories split between the reviewers. One takes the largest and most macro-heavy files. The other takes platform-specific variants and generated files, to confirm that the script excludes them. The two samples are disjoint, and the reviewers work in separate contexts.